Broad access doesn't pull a custom role into inspection on its own: with **Capability access** at **All generally available** or **All capabilities**, it still has to be selected. Traffic without a member, such as Claude Tag conversations in Slack or API key requests, goes uninspected. Members go uninspected entirely when no selected role is held by anyone set to **Custom roles**. These three rules apply to Inference hooks, the Claude Enterprise feature that sends requests to an AI security server for a verdict, while **Inspect** is set to **Only selected roles**.